**curl example for Create Service Account (Claude API, beta)**

Create Service Account, `POST /v1/organizations/service_accounts`, can be called with curl. This request creates a service account (a named non-human workload identity) called `ci-deploy-bot`:

```bash
curl https://api.anthropic.com/v1/organizations/service_accounts \
    -H 'Content-Type: application/json' \
    -H 'anthropic-version: 2026-10-21' \
    -H "Authorization: Bearer $ANTHROPIC_API_KEY" \
    -d '{
          "name": "ci-deploy-bot"
        }'
```

Despite the variable's name, `$ANTHROPIC_API_KEY` must hold an OAuth access token with the `org:admin` scope here. The beta endpoint does not accept Admin API keys.